Ingrid, a bioinformatics developer, refreshed her Google Cloud sign-in twice, and Claude Code still answers with `Google Cloud credentials expired or invalid`. She can't tell whether the credential works at all, and she wants a test that leaves Claude Code out of the picture.

The message means a request to Google Cloud's Agent Platform returned a 401, which is how Agent Platform reports credential expiry. When it repeats after a refresh, the next step is to confirm that the identity works outside Claude Code:

```bash
gcloud auth application-default print-access-token
```

She runs it in the same shell. The check doesn't apply if the message's hint says credentials are managed by this environment, in which case she retries or contacts her administrator. With `CLAUDE_CODE_USE_ANTHROPIC_GOOGLE_CLOUD` set, she follows the steps for Claude Models on Google Cloud (Anthropic managed) instead.